**I typed a follow-up while Claude Code was still busy running tools, and it got picked up before the turn ended. Can I spot those messages in our OpenTelemetry data, or do they look like any other prompt?**

You can spot them on Claude Code v2.1.324 or later. The `claude_code.user_prompt` event has a `delivery.mode` attribute, and its value is `"mid_turn"` when Claude Code pulled the prompt from the queue while a turn was already running. A message you queued during Claude's tool calls is the typical example.

A prompt that started a turn gets no `delivery.mode` attribute at all. Filter on `delivery.mode` equal to `"mid_turn"` to find queued prompts, and on a missing attribute to find turn-starting ones. Versions before v2.1.324 don't emit the attribute, so its absence there tells you nothing.